So that an agent or a CI system can observe it at runtime, each unit of a React app can declare a machine-readable DOM contract, alongside its fixtures and its invariants. Anthropic's How We Claude Code workshop calls this a verifiable component architecture and applies it to every unit of the todo app in phase 3, `phase-3-verify/`.